**Safe to delete the environment's Secret and let Helm rebuild it?**

*A coworker says that always clears a failed `helm upgrade` after restoring self-hosted Claude Managed Agents on Kubernetes.*

"Always" is too strong. Delete it only when the log of the environment Job, which checks the environment's key against the database, says `Secret {namespace}/{name} records key {key}`. In that case, take the namespace and name from the message:

```bash
kubectl -n <namespace> delete secret <name>
```

Then run the server's `helm upgrade` once more. That run recreates the deleted Secret, and the recreated Secret holds a new environment key rather than the earlier one.

When the Job's log shows any other error, leave the Secret in place and fix that error instead.